`--from` supplies `axt-verify` with a checkpoint file, and the file is itself checked against the Access Transparency transparency log (beta) trust anchors. Its signature has to verify under the ECDSA key built into your release; if it does not, the exit status is `1`. The origin is tested too: a file given with either `--from` or `--from-trusted` fails, again with status `1`, when its origin is not the one belonging to your organization.